**Q: I've started sitting in on an MCP working group's calls. Are there ranks, or is everyone equal?**

Model Context Protocol (MCP) working groups and interest groups have four participation levels. An Observer is anyone interested in following the work, with read access, the option to attend meetings and limited discussion participation. A Participant is an active contributor to group discussions who can propose agenda items and take part in async votes. A WG Member is a sustained contributor with demonstrated expertise and is counted for quorum, which applies in working groups only. At the top, a Lead (called a Facilitator in an interest group) provides operational leadership: setting the agenda, facilitating and escalating. If you are only following along, you are an Observer. To be listed as a Participant, ask a Lead.